A quality manager wants her inspectors to see the new register of nonconformances and wonders whether they already can. With the Claude for Manufacturing plugin, they cannot until she acts. Its live dashboards, the Operations Command Center and the Quality Register, are pages in the Claude artifact store that stay private until the user shares them. Sharing is something she does herself in claude.ai. The plugin's `live-dashboard.md` states that no skill shares a dashboard and no skill says it is shared. It forbids skills from writing "shared with the team," "posted," "published to the plant" or "scheduled." The line that reports a successful update says so directly, ending with "Private to you until you share it."